**I need something quick and cheap for the small helper agents in a bigger system. Which Claude model?**

Claude Haiku 5.5. Among the models on the Claude Platform, Anthropic labels it the "Fastest, most cost-effective model," and one of the two uses it names is exactly yours: sub-agents inside larger multi-model systems, meaning the helper agents in a setup that combines several models.

The other use Anthropic lists for Haiku 5.5 is real-time, latency-sensitive product experiences, where response time matters. When budgeting, note that its price has two tiers, one for prompts of 100K tokens or fewer and a higher one for longer prompts.